# Troubleshooting: updating a memory store on Amazon Bedrock

This entry covers the beta Update a Memory Store endpoint of Claude Managed Agents on Amazon Bedrock, `POST /anthropic/v1/memory_stores/{memory_store_id}`. A memory store is a named container for agent memories. When an update does not go as planned, compare the request with the rules below.

**The response is HTTP 400.** One defined cause is an archived store: the endpoint fails with status 400 when the store named in the path has been archived. Confirm which store the `memory_store_id` path parameter refers to. It must be the store's ID, which looks like `memstore_...`.

**The new name is in doubt.** A `name` needs at least 1 character and at most 255. An empty string is therefore too short. Look as well for control characters, which a name may not contain.

**The description is long.** The ceiling for `description` is 1,024 characters. Shorten the text to fit.

**The old description should be gone.** The way to clear a description is to send an empty string:

```json
{
  "description": ""
}
```

Note the difference from `name`, where the minimum length of 1 rules out the empty string.

**The metadata may be over a limit.** Three limits apply to `metadata`:

| Item | Limit |
|---|---|
| Key-value pairs after the change | at most 16 |
| Key length | 1 to 64 characters |
| Value length | at most 512 characters |

The limit of 16 refers to the pairs that the store holds after the update, so count the pairs already stored along with the ones being added.